`async_mcp_tool`, `mcp_message`, `mcp_resource_to_content` and `mcp_resource_to_file` are the four client-side MCP helpers in the Anthropic Python SDK. In that order, they convert Model Context Protocol (MCP) tools to Claude API tools, prompt messages to Claude API message format, a resource to a content block, and a resource to a file object for upload. All four come from one module:

```python
from anthropic.lib.tools.mcp import (
    async_mcp_tool,
    mcp_message,
    mcp_resource_to_content,
    mcp_resource_to_file,
)
```